**Side by side: dumping the database on Kubernetes and on Docker Compose**

Self-hosted Claude Managed Agents runs on either Kubernetes or Docker Compose. Before an upgrade that migrates the database, both kinds of deployment back it up by piping `pg_dump` output into the `age` encryption tool, with the public key in `cma-backup.agepub`. They differ in where `pg_dump` runs and in what the operator fills in.

| | Kubernetes | Docker Compose |
| --- | --- | --- |
| Where `pg_dump` runs | On the machine running the upgrade | In the `postgres` service, from the old Compose directory |
| How it finds the database | A connection string | `$POSTGRES_USER` and `$POSTGRES_DB` |
| What to replace | `<connection-string>` and `<old-version>` | `<old-version>` only |

On Kubernetes, the connection string is the value of `migrate.database.url` in the server values file. When that setting is absent, `database.url` supplies it. The password is omitted, since the command prompts for it, and a certificate path has to point at a copy on the machine making the backup.

```bash
set -o pipefail
PGSSLMODE=require pg_dump -d '<connection-string>' -Fc \
 | age -r "$(cat cma-backup.agepub)" -o cma_server-<old-version>.dump.age
```

On Docker Compose, the two variables are typed exactly as shown and are not swapped for real values. The stack's database must still be running at this point.

```bash
set -o pipefail
docker compose exec -T postgres sh -c 'pg_dump -U "$POSTGRES_USER" -d "$POSTGRES_DB" -Fc' \
 | age -r "$(cat cma-backup.agepub)" -o cma_server-<old-version>.dump.age
```

One rule about the output applies to both. `<old-version>` takes the number of the release being replaced, and the resulting file name must not already exist, because `age` overwrites existing files.